**How do I submit a bunch of Claude requests at once from PHP?**

*I've got a few hundred prompts to run through the Claude API and I'd rather not loop over single calls. What's the batch call in the PHP SDK?*

Use the Message Batches API, which accepts many message requests in one submission. In the Claude API PHP SDK the method is `$client->messages->batches->create()`, and you hand it an array of request entries through the named argument `requests:`.

```php
$batch = $client->messages->batches->create(requests: [
    ['customID' => 'req-1', 'params' => ['model' => 'claude-opus-5-6', 'maxTokens' => 1024, 'messages' => [...]]],
    ['customID' => 'req-2', 'params' => [...]],
]);
```

Every element of that array is one request. Keep `$batch->id` from the return value, because you need it later to check the batch's status and read its results.